A travel agency's booking assistant calls a slow MCP tool, and halfway through, the job stops moving. The developer, Tomasz, assumes that the server has hung and restarts everything.

The server may simply be waiting for him. In the MCP Tasks Extension (SEP-2663, created 2026-04-27, status Final, with the current MCP specification authoritative for later changes), a task is a handle for an asynchronously processed tool call. Its status `input_required` means the server needs input from the client before the task can go on.

When Tomasz's client polls with `tasks/get` and sees `input_required`, the response lists the outstanding requests in the `inputRequests` field. The client MUST inspect that field. It SHOULD then supply answers through the `inputResponses` field in subsequent `tasks/update` requests. Restarting is the wrong move; reading `inputRequests` and replying is the intended flow.